No token and no environment variable should ever appear as printed output in a workflow log of the Claude Agent SDK for Python's repository, and every GitHub Actions workflow there should keep its `permissions:` block to a minimum. Both instructions are written down for anyone editing workflows in the project file CLAUDE.md of anthropics/claude-agent-sdk-python.